**Error reference: `user_profile_billing_not_authorized`**

Seeing `user_profile_billing_not_authorized` from the Claude API is expected once a Claude Platform OAuth (beta) connection has ended: the API refuses requests that bill the customer on that connection. The connection's tokens stop working as well. One exception exists for connections approved with the deprecated `org:billing_attribution` scope, whose access token might keep working until it expires.